Seeing `thinking` blocks in a Claude Sonnet 5.5 response after switching thinking off is expected on the Claude API. Those blocks hold summary text and are progress updates, the brief notes the model leaves between one tool call and the next. No up-front thinking took place. Pass them back exactly as received along with everything else in the turn. This behavior belongs to the thinking type `"between_tools"`, which works at `high` effort or lower.